Board members using a homeowners' association portal should be alerted when their minutes-drafting agent needs an answer. The portal runs on Python and Flask, and it currently polls.

A Claude Managed Agents webhook (beta) handler replaces the polling. Install the extra with `pip install "anthropic[webhooks]"` and set `ANTHROPIC_WEBHOOK_SIGNING_KEY` to the endpoint's secret.

```python
from flask import Flask, request
import anthropic
import standardwebhooks

client = anthropic.Anthropic()
app = Flask(__name__)


@app.route("/webhook", methods=["POST"])
def webhook():
    try:
        event = client.beta.webhooks.unwrap(
            request.get_data(as_text=True),
            headers=dict(request.headers),
        )
    except standardwebhooks.WebhookVerificationError:
        return "invalid signature", 400

    if event.data.type == "session.status_idled":
        session = client.beta.sessions.retrieve(event.data.id)
        notify_user(session)
    return "", 204
```

The body goes in as text along with the headers. A bad signature or a stale payload raises the error, which becomes a 400. Events hold no full object, so the handler fetches the session by ID, passes it to the portal's own `notify_user`, and acknowledges with a `2xx`.